A marketing agency's plugin repository gains a new plugin every couple of weeks, and Lena, an Owner of the agency's Claude Team organization, keeps opening each new row to choose who gets it. She would prefer to decide once.

The **Default access** setting on a marketplace's page does that. Under **Marketplaces** in **Organization settings** (Team and Enterprise plans), Lena selects the marketplace and picks a value. Availability is what determines whether members can see a plugin, install it, receive it automatically, or must keep it on. The marketplace-level value covers every plugin from that marketplace that lacks a setting of its own, and plugins that arrive later are covered too. A plugin she has already set individually keeps its own value. Anthropic's directory is narrower: its **Default access** offers only **Not available** and **Available to install**.